A math tutoring app grades students' worked solutions and needs a tidy JSON verdict with a score and a comment. The developer wants Claude to reason through each solution first, and fears that forcing a format will squeeze that reasoning into the two fields. The app also gives Claude a calculator tool whose results are plain text.

With structured outputs on Claude Platform, the response schema sent in `output_config.format` applies only to Claude's direct output. Three things fall outside it: tool calls, tool results, and thinking, which is Claude's reasoning before the final response.

Claude can therefore think freely about the student's work and still deliver the verdict as structured JSON in the final response. The calculator's results need not match the grading schema. To validate the calculator's inputs, the developer uses a separate feature, strict tool use, by setting `strict: true` on that tool.